The string `example-mcp` appears twice in a migrated request for Claude's MCP connector (beta), the Messages API feature that reaches remote Model Context Protocol (MCP) servers:

```json
"mcp_servers": [
  {"type": "url", "url": "https://mcp.example.com/sse",
   "name": "example-mcp", "authorization_token": "YOUR_TOKEN"}
],
"tools": [
  {"type": "mcp_toolset", "mcp_server_name": "example-mcp"}
]
```

The first occurrence is carried over untouched from the deprecated `mcp-client-2025-04-04` format, as are the server's `type`, `url` and `authorization_token`. The second is new. Once tool settings live apart from the server definition, they need a way to say which server they belong to, and the field that does so is `mcp_server_name`.